**A variant that appears to be free**

*Funny bug: one variant on my custom Claude API hillclimb results page shows `$0` in the cost column. My script couldn't work out its cost and fell back to zero. Harmless default?*

Change the fallback. On a results page built in addition to `report.html`, a cost that could not be computed is written as "not measured", never as `$0`. The zero states a figure that nobody measured, and it sits in the variants table beside real costs where a reader would take it as one. Have the script that builds the page print the words "not measured" in that cell whenever the computation isn't possible.